**Reference: the tools of the Revnu connector**

The Revnu connector for Claude links Claude to Revnu, an AI growth agent for go-to-market work. Its marketplace listing names 24 tools, which are grouped here by subject.

| Group | Count | Tools |
|---|---|---|
| Agent and account | 7 | `ask_revnu`, `agent_message_status`, `agent_status`, `agent_thread`, `whoami`, `customer_sync`, `results_get` |
| Leads | 4 | `lead_get`, `lead_note_add`, `lead_update`, `leads_list` |
| Blocklist | 3 | `blocklist_add`, `blocklist_list`, `blocklist_remove` |
| Workflows | 2 | `workflow_delete`, `workflow_pause` |
| Review | 8 | `review_answer`, `review_dismiss`, `review_get`, `review_list`, `review_request_changes`, `review_search`, `review_send`, `review_snooze` |

The review group is the largest, with a third of all the tools, and each of its names begins with `review_`. The agent and account group comes next with seven, three of which begin with `agent_`. Among the lead tools, the listing tool is spelled in the plural, `leads_list`, while the other three use the singular prefix `lead_`. The workflow group is the smallest and holds only `workflow_delete` and `workflow_pause`.

Besides delegating work to Revnu, Claude can use the connector to read the user's Revnu account. According to the listing, Claude can browse leads, pipeline and results, and it can see what is waiting for the user's review. It can also list, pause or delete workflows that already exist in the account.